A recruiting site in PHP parses résumés with Claude. Every candidate has a name, but plenty list no portfolio link, and the developer has been planning a placeholder string such as "none" to cover the gap.

No placeholder is needed with structured outputs in the Claude PHP SDK, which builds a JSON schema from a class's PHP 8 property types. Nullability decides whether a field is mandatory: a property declared as `?type` becomes an optional field, and every non-nullable property becomes a required one.

```php
use Anthropic\Lib\Concerns\StructuredOutputModelTrait;
use Anthropic\Lib\Contracts\StructuredOutputModel;

class Candidate implements StructuredOutputModel
{
    use StructuredOutputModelTrait;

    public string $name;           // required
    public int $yearsExperience;   // required
    public ?string $portfolioUrl;  // optional
}
```

Adding the `?` makes a field optional, and removing it makes the field required. The Claude Java SDK differs, because its class-derived schemas mark all properties as required.